Getting requests accepted by `claude-opus-5-6` is only part of a migration, since some values in your Messages API code were chosen with another model in mind. Compare results at more than one effort level, look again at the cap you set on output tokens, and reread your prompts. These three steps apply to a move to Claude Opus 5.6 from any Opus or Sonnet starting model, including Claude Opus 5.5.